# Design note: a closed stream isn't a finished turn

**Scope.** This note covers clients that read session event streams from self-hosted Claude Managed Agents and whose server is moving to 0.20.0.

**Problem.** Our client assumes that a stream ends only when the work ends or an error arrives. Two changes broke that assumption:

- Releases after 0.17.0 began closing a stream 1 minute after the client's single sign-on token expires. The turn carries on, and no error reaches the client.
- Releases after 0.16.0 began closing a stream that has gone 10 minutes without an event. This close is also silent, and the turn might still be running.

**Which change is new to a deployment.** Upgrade changes are grouped by starting release, and the operator stops at the group for the installed release. For a server on 0.17.0, only the token change is upgrade work, because the 0.16.0 group doesn't apply to it. A server on 0.16.0 takes on both, along with the rest of the 0.17.0 and 0.18.0 groups.

**Decision.** After a stream closes, the client does the following:

1. Get a fresh token if the old one expired.
2. Reconnect to the stream.
3. List past events and process the ones that it missed.

**Interim measure.** When upgrading from 0.16.0 or earlier, the operator raises `limits.event_stream_idle_timeout` until clients reconnect and list past events.

**Related silent changes.** Error handling won't catch two other changes that came after 0.16.0. A number sent for a memory store's `access` yields the opposite permission. Existing agents that use fast mode on Claude Opus 4.8, or on any model through Amazon Bedrock, Microsoft Foundry, or a `bedrock-invoke` model gateway, run at standard speed when they miss the fast mode requirements.